**Q: Does a Claude Managed Agents session spin up its own environment, or do I have to supply one? Java SDK.**

You supply one. The session creation call references an agent and an environment that both exist already, each by ID. The environment comes from an earlier `client.beta().environments().create(...)` call, and its ID begins with `env_`. The agent comes from `client.beta().agents().create(...)`. With both in hand, start the session through the beta namespace:

```java
var session = client.beta().sessions().create(SessionCreateParams.builder()
    .agent(agent.id())
    .environmentId(environment.id())
    .title("Quickstart session")
    .build());
System.out.println("Session ID: " + session.id());
```

`.agent(...)` names the agent, `.environmentId(...)` names the environment, and `.title(...)` labels the session.